"My session dropped out of auto mode and I never touched anything," a developer tells Sofia at the internal help desk. She wants to see what the mode was, what it became, and what caused the switch.

Claude Code's OpenTelemetry event `claude_code.permission_mode_changed`, logged for some permission mode changes, carries three attributes for this. `from_mode` is the previous mode, for example `"default"`, `"plan"`, `"acceptEdits"`, `"auto"`, or `"bypassPermissions"`. `to_mode` is the new mode. `trigger` is the cause, for example `"shift_tab"`, `"exit_plan_mode"`, or `"auto_gate_denied"`.

Sofia filters for records where `from_mode` is `"auto"` and reads `trigger` on each. Her query shouldn't require that attribute, because `trigger` is absent for some changes, such as when the SDK sets the permission mode through `setPermissionMode()`.